The `id` of an agent in Claude Managed Agents (beta) is the handle that sessions use to pick up a stored configuration. An agent is a reusable, versioned resource that defines persona and capabilities: model, system prompt, tools, MCP servers and skills. You create it a single time, receive an ID like `agent_01HqR2k7vXbZ9mNpL3wYcT8f`, and reference that ID whenever a session starts.